**I assumed an emit-only MCP event type can't be polled, since there's no upstream feed to read. Is that right?**

No, it can be polled. An emit-only event type is one that wraps a push-only upstream and has no check function, so the server just emits each event as it arrives. SEP-3415 (the MCP Events Extension, created 2026-10-05) says in its non-normative SDK guidance that server SDKs SHOULD provide an in-memory ring buffer for this case. The buffer keeps a bounded window of emitted events for each event type, and that window is configurable by time, by count, or by both. When a client calls `events/poll` for an emit-only event type, the SDK answers from this buffer. Since the window is bounded, it holds only recent events and is not a full history.